To change effort mid-conversation without losing Claude's cached prompt prefix, carry the change in a `role: "system"` message within `messages`, which works on models that support per-message effort. Spelling out the model's default effort is also safe, as it counts the same as leaving the setting out. Other changes risk invalidating the messages cache and, depending on the model, the tools and system caches. The setting that carries this prompt caching risk is `output_config.effort`.